**Before our team looks at Accenture's Cyber.AI, I'd like to know whether Accenture tried this on itself. Any numbers?**

Accenture did validate at scale internally first, on its own global IT infrastructure. In Anthropic's May 21, 2026 article on Claude Opus security partners, Accenture reported raising security testing coverage from roughly 10% to over 80% across 1,600 applications and 500,000+ APIs. It also reported cutting scan turnaround from 3–5 days to under an hour. Those figures describe Accenture's own environment, and the article said they underpin what Cyber.AI, Accenture's agentic security platform that Opus reasons across, now delivers to clients.